**One mandatory plugin among many optional ones**

At an accounting firm, Hamid wants every employee to have the expense plugin, while the rest of the firm's collection stays optional. He considered splitting the collection into two repositories.

A single entry is enough in Claude Desktop on 3P (third-party deployment). Within `allowedPluginMarketplaces`, the `plugins` map sets installation for single plugins. Its names come from `marketplace.json`, capitals included, and `*` stands for all the others.

```json
{
  "source": "github",
  "repo": "example-firm/private-plugins",
  "credentialKind": "userGit",
  "installationPreference": "by_plugin",
  "plugins": { "Expenses": "required", "*": "available" }
}
```

The map works only when `installationPreference` is `by_plugin`. With any other value, the entry is dropped. Hamid should update all devices before rolling this out, because an older version of the app adds no plugins and keeps those it has.